# Troubleshooting the Claude Tag custom connector form

These entries cover the form that admins use in Claude Tag to connect a service missing from the **Add a connector** list. Its fields are **Name**, **Credential type**, **Allowed websites**, **Path prefixes** (optional), and **Custom headers**.

**The Custom headers field is missing.** That field holds extra headers an API requires beyond the credential, and it is shown only for the Bearer credential type.

**The Path prefixes field is missing.** Check whether the credential type is **MCP Connector**. For that type, the field appears only when the chosen provider doesn't fix its own hosts and paths.

**Path prefixes was left blank for `api.atlassian.com`.** The field, which restricts the credential to specific URL paths under the host, is optional in general but required for that host.

**MCP Connector won't connect our OAuth API.** The type is an OAuth sign-in to one of the providers in its picker or to a remote MCP connector that your organization has added on claude.ai. It can't connect other OAuth APIs.

**Claude acts as the admin who set up the connector.** With **MCP Connector**, an admin signs in once and the agent acts as that account. For a remote MCP connector, fixed headers can be sent instead of signing in.

**A connector registered in Claude Tag shows up in organization settings.** The **MCP Connector** type draws on the organization's connector library. Registering a new connector with **Add custom connector…** adds it to that library, on the **Connectors** page at `claude.ai/admin-settings/connectors`, and not only to Claude Tag.

**The library entry is still there after removal.** Removing the Claude Tag connector leaves the library entry in place.